**Running a prefixed interpreter command without a prompt**

This command launches an interpreter with an environment variable assigned in front of it:

```
FOO=bar python3 app.py
```

Starting with Claude Code 2.1.292 (October 6, 2026), commands of this form ran with no prompt under one condition. Strict sandbox mode has to be set, and in one of three places: managed settings, user settings, or settings passed with `--settings`. The feature that was improved is called sandbox auto-allow.